**Q: Quick check: to read a Zoom Doc through the Zoom plugin's MCP tools, all I pass is the document's ID, and I get Markdown back?**

Correct. The tool is `get_file_content`, on the dedicated Zoom Docs MCP server (`zoom-docs-mcp`) bundled with the Zoom plugin in the anthropics/knowledge-work-plugins repository. It retrieves a Zoom Docs document in Markdown format, and the plugin's tool reference gives its verified scope as `docs:read:export`. The one required parameter is a string, `fileId`, the unique identifier of the document file. Watch the spelling: this tool takes `fileId`, while the companion tool `create_file_with_content` returns a field named `file_id`.